**Q: New here. I'm building a little dashboard for my Claude Managed Agents sessions. Which status values should it expect?**

Plan for four. In the Managed Agents beta (header `managed-agents-2026-04-01`), a session reports one of these:

- `idle`: the agent is waiting for you to give it input.
- `running`: the agent is executing right now.
- `rescheduling`: a transient error happened, and the session is retrying automatically.
- `terminated`: the session has ended.

Your dashboard can treat `rescheduling` as a temporary state, because the retry happens without action from you. To get the current value with the Python SDK, retrieve the session and read its `status`:

```python
retrieved = client.beta.sessions.retrieve(session.id)
print(f"Status: {retrieved.status}")
```